**Q: I need to convince my team that adding prompts to our MCP server is worth the time. What do we gain?**

Prompts on an MCP (Model Context Protocol) server are pre-built instructions that clients can use in place of writing their own, and they bring four key benefits:

- **Quality control:** you can test and refine each prompt before users ever see it.
- **Consistency:** users get reliable results every time.
- **Specialization:** a prompt can be tailored to the specific domain your server covers.
- **Reusability:** multiple clients can use the same well-crafted prompts.

Take a document-management server with a prompt that rewrites documents in Markdown. Your team tunes the wording for document formatting, tests it, and then more than one client can use that same prompt.